**How to install Claude for PowerPoint for yourself**

Claude for PowerPoint, the add-in that brings Claude into PowerPoint, is generally available to people on Pro, Max, Team, or Enterprise plans. These steps cover a personal installation.

**Check your PowerPoint build first.** The add-in runs in three places:

- PowerPoint on the web is supported.
- PowerPoint on Windows is supported with a Microsoft 365 subscription, at build 16.0.13127.20296 or later.
- PowerPoint on Mac is supported at version 16.46 or later.

A Mac has a second requirement: the operating system must be macOS 13.3 or later. If your Mac runs an earlier version of macOS, open PowerPoint on the web in a current browser and use the add-in there.

**Install and sign in.**

1. Open the listing named "Claude for Microsoft 365" on Microsoft AppSource, at https://marketplace.microsoft.com/en-us/product/office/WA200010725?tab=Overview. The listing carries the Microsoft 365 name, not the PowerPoint name.
2. Select "Get it now" to install the add-in.
3. Open PowerPoint, activate the add-in, and sign in with your Claude account.

**A warning for Windows users.** Following the Microsoft 365 updates of September and October 2026 on Windows, some users found that their chat history and uploaded skills were missing from the Claude add-in. Anthropic said that it was working with Microsoft to solve the problem.